For development work on the Anthropic SDK for TypeScript, only one package manager has official support. A contributor who picks a different tool may find that it works, but the contributing guide of the anthropic-sdk-typescript repository does not officially support it for development. The supported choice, and the one the repository itself uses, is `pnpm` (pnpm.io).